The developer of a concert-merchandise shop's support agent wants to drop an expensive double-checking rule but fears refunds going out with wrong amounts. Deleting the rule outright feels too blunt.

A stale rule can be narrowed instead. Claude Code's `/claude-api prompt-audit` command did this in an example run on a support-desk prompt for Claude Opus 5:

```text
-After any refund or escalation, verify twice before submitting: re-fetch
-the order, re-check every figure in your reply against the fresh lookup,
-and review the reply a second time for errors.
+Before submitting a refund or an escalation, re-fetch the order and confirm
+every figure in your reply matches the fresh lookup.
```

One check survives: a fresh order lookup, with the reply's figures confirmed against it. The second review of the reply is gone. The command also listed what it deliberately left unchanged, namely the refund window, the tone requirement and the quality bar.